# The lockfile: how `ant apply` remembers what it created

The `ant` CLI's `ant apply` command (version 1.30.0 or later) follows a short cycle. You describe a Claude API resource in a file, run the command, approve the plan, and commit the `claude-lock.json` that it writes. When you later edit the file and run the command again, the plan is an update and not another create. The lockfile is what connects those two runs.

```json
{
  "version": 1,
  "origin": {
    "base_url": "https://api.anthropic.com",
    "organization_id": "1b0c2a4d-6c1f-4f0e-9a57-2e8d1c3b4a5f",
    "workspace_id": "wrkspc_01JwQvzr7rXLA5AGx3HKfFUJ"
  },
  "resources": {
    "./agents/summarizer.md": {
      "kind": "agent",
      "id": "agent_011CYm1BLqPXpQRk5khsSXrs",
      "version": "1",
      "hash": "d23251c8d99b3613a64f3f8d87f5fad4",
      "stamp": "1"
    }
  }
}
```

`origin` says where the resources live: the API base URL, the organization, and the workspace. `resources` is a map keyed by file path, and each entry ties one file to the ID of the resource it produced. To start a session with the summarizer agent, you would read its `id` from this entry.

The remaining fields detect change, which can come from two directions. A local edit is caught through `hash`, a fingerprint of what `ant apply` most recently sent. An edit made outside the files is caught in a way that depends on the kind. For agents and skills, the recorded version is compared with the current version. For every other kind, the comparison uses the `updated_at` timestamp stored in `stamp`.

Two habits follow. The first run writes the lockfile into whichever directory you run it from, so run it from the repository root. The lockfile also belongs in version control with the resource files, since a later run, whether local or in CI, relies on it to locate existing resources.